**Q: Linux, bash. Want Fable 5.2 as my permanent Claude Code model. Commands?**

Append an export of the `ANTHROPIC_MODEL` environment variable to `~/.bashrc`, then source the file so the change is applied:

```
echo 'export ANTHROPIC_MODEL="claude-fable-5-2"' >> ~/.bashrc
source ~/.bashrc
```

Here `claude-fable-5-2` is the model ID for Fable 5.2, and any other supported ID can take its place. To finish, close the terminal entirely, open it again and start Claude Code with `claude`. From then on, Fable 5.2 is the default for your future Claude Code terminal sessions. These commands assume that `echo $SHELL` returns `/bin/bash`, while zsh users edit `~/.zshrc` instead.